**Q: I'm writing a switch statement on `action` for connector-share-created events in the Compliance API. What cases do I need, and what's the safe default?**

On the `claude_artifact_connector_share_created` activity, which `GET /v1/compliance/activities` returns when a member turns on Live sharing for a connector (MCP server) on an artifact, `action` has two values you will see today:

- `created`: the share is new.
- `replaced`: the share took the place of the same member's earlier share of this connector on this artifact, with a new set of approved calls.

The schema also lists `unspecified`, but it is never emitted. More values may be added over time, so don't throw an error on something unfamiliar. Make your default branch treat any unrecognized value as `created`.